**Before and after: time savings reported for Claude-powered agents**

Several deployments in Anthropic's guide "Building effective AI agents" report time saved. The figures differ in kind, and each is listed here with its basis.

1. **Augment Code (coding).** Before: an enterprise customer's CTO estimated a project at 4-8 months. After: it was completed in 2 weeks. Developer onboarding went from weeks to 1-2 days. The project comparison concerns one customer and is measured against an estimate.

2. **Intercom's Fin AI agent (customer support).** Before: 30-minute response times. After: seconds. Fin is powered by Claude and supports over 45 languages.

3. **Inscribe's AI Risk Agents (financial services).** Before: 30 minutes per fraud review. After: 90 seconds, a 20x reduction, alongside a 70x increase in output. These numbers come from client examples.

4. **Advolve (marketing).** The guide gives a percentage: a 90% cut in operational work time. It pairs this with a 15% increase in customer return on ad spend (ROAS) and reports "human-level ROAS when managing multi-million dollar budgets in under 30 days" for major enterprise clients whose ad budgets exceed $100M.

5. **Thomson Reuters CoCounsel (legal and tax).** Here the evidence is what customers said. They "can easily see it cutting the time in half, maybe even more," they called the efficiency "staggering," and they said professionals were freed to "focus on higher-level, more strategic work."

Intercom and Inscribe share a 30-minute starting point but measure different tasks: answering a support request and reviewing a case for fraud.